**I want a Claude Code hook to run a `.ps1` script in my project folder, but I get `PowerShell started no program`. How should I write the command?**

PowerShell prints a bare quoted path instead of running it. For a `.ps1`, `.cmd`, or `.bat` file, or a `.exe` whose path contains a variable, set `"shell": "powershell"` and place the `&` operator in front of the quoted path. Environment variables need PowerShell's form, such as `$env:CLAUDE_PROJECT_DIR`. The exception is `$HOME`, which you leave as written.

```json
{
  "type": "command",
  "shell": "powershell",
  "command": "& \"$env:CLAUDE_PROJECT_DIR\\.claude\\hooks\\check.ps1\""
}
```

With `&` in place, PowerShell runs the file at that path.